Fine-tuning and RLHF (reinforcement learning from human feedback) exist to refine a model into something useful for a wide range of tasks. Before that refinement, a model has no inherent talent for following instructions or answering questions, and often only a highly skilled prompt engineer can elicit the desired behavior. An autoregressive model such as Claude's underlying model has, at that point, been trained on a large unlabeled text corpus to predict each next word from earlier context. That initial stage is pretraining.